**`.tracerProvider(...)` on the `OpenTelemetryOptions` builder**

`.tracerProvider(tracerProvider)` hands a specific OpenTelemetry tracer provider to one Anthropic Java SDK client. It is called on the `OpenTelemetryOptions` builder, and the built options are then passed to the client builder's `openTelemetry(...)` method. Here the provider logs spans to the console:

```java
var tracerProvider = SdkTracerProvider.builder()
    .addSpanProcessor(SimpleSpanProcessor.create(LoggingSpanExporter.create()))
    .build();
var client = AnthropicOkHttpClient.builder()
    .fromEnv()
    .openTelemetry(OpenTelemetryOptions.fromEnv().toBuilder()
        .tracerProvider(tracerProvider)
        .build())
    .build();
```